The Messaging Comparison Matrix is a table in the brief produced by the competitive-brief skill (`/competitive-brief`), which belongs to the marketing plugin in Anthropic's knowledge-work-plugins GitHub repository. Each column holds a company, and the five rows are the dimensions being compared: primary tagline, target buyer, key differentiator, tone/voice and core value proposition. One condition applies to the columns. The skill tells Claude to include the user's own company only if the user provided their positioning context.